The `anthropic_rbac_role` data source of the Anthropic Terraform provider returns five read-only attributes describing an RBAC (role-based access control) Role. They are `id`, the role's ID; `display_name`, its name; `source`, which says whether the role is built-in or custom; `created_at`, when it was created; and `updated_at`, when it was last updated. Of these, `source` is a nested attribute, and the other four are Strings.